**Building a monthly SQL summary of Access Transparency activity**

Suppose an eligible organization with Access Transparency enabled copies its events from the Compliance API Activity Feed into a database. One table is enough. Human-view events (`anthropic_access`) and preservation events (`cmek_preserve`) have the same fields and differ only in type, so the loader that parses one parses the other. The request differs only in the `activity_types[]` value:

```bash
curl --fail-with-body -sS -G \
  "https://api.anthropic.com/v1/compliance/activities" \
  --data-urlencode "activity_types[]=cmek_preserve" \
  --data-urlencode "limit=50" \
  -H "x-api-key: $ANTHROPIC_COMPLIANCE_ACCESS_KEY" \
  -H "anthropic-version: 2026-10-21"
```

With rows stored in a table of your own, here named `at_events`, a query can turn each `reason_code` into a readable label:

```sql
SELECT type,
  CASE reason_code
    WHEN 'safety_review'
      THEN 'Viewed: usage-policy or safety investigation'
    WHEN 'incident_response'
      THEN 'Viewed: incident affecting our organization'
    WHEN 'policy_violation_investigation'
      THEN 'Preserved: Trust and Safety policy-violation investigation'
    WHEN 'csae_report'
      THEN 'Preserved: evidence for a child safety (CSAE) report'
    ELSE 'Unrecognized code'
  END AS reason,
  COUNT(*) AS events
FROM at_events
GROUP BY type, reason_code;
```

The four `WHEN` branches exhaust the values in use, because the reason codes form a closed set. The `ELSE` branch still has a purpose. Anthropic will update its Access Transparency page should it introduce another code, and the branch keeps such rows visible until the query is revised.

Grouping by `type` prevents a misleading total. Summing every row under a heading like "human views" would overcount, since `cmek_preserve` rows are not views. Preservation ordinarily follows a person's review, yet an automated safety pipeline can start it too, and the event is written either way. Those rows belong under a heading such as "retention state changes".